**I found `amount="500000"` in our admin script and panicked. Are we really letting one person spend half a million a month on Claude?**

No. The Spend Limits API for Claude Enterprise expresses money as strings in minor units such as cents, so in cents `"500000"` is 5,000 whole units, or $5,000 in dollars. The Python SDK call looks like this:

```python
client = anthropic.Anthropic()

spend_limit = client.beta.organization.spend_limits.set(
    scope={"type": "user", "user_id": "user_01AbCdEfGh"},
    amount="500000",
    period="monthly",
)

print(f"id: {spend_limit.id}")
print(f"amount: {spend_limit.amount}")
```

`scope` names the member who gets the cap, `amount` is the new cap and `period` makes it monthly. The response gives you the spend limit's `id` and `amount`. Running it takes an Enterprise Admin API key with `write:spend_limits`.